**Q: I'm new to Claude Code. My build spits out a long error log. Do I have to paste it into a chat, or can I feed it in from the shell and save the explanation?**

You can do it all from the shell. Claude Code's non-interactive mode, turned on with the `-p` (or `--print`) flag, reads stdin, so an ordinary pipe delivers the log and an ordinary redirect captures the reply:

```bash
cat build-error.txt | claude -p 'concisely explain the root cause of this build error' > output.txt
```

Here the contents of `build-error.txt` go in alongside the prompt, and Claude's explanation lands in `output.txt`. Swap in a file from your own project. Piped stdin is capped at 10MB, so put anything larger in a file and name its path in the prompt.